Each time a museum docent signs up, misses a training session or deserves thanks, the volunteer office assistant writes a fresh email. She keeps old messages in a drafts folder and edits them by hand, so the tone drifts and newsletters go out irregularly.

A template library from Claude replaces that folder. In Claude Academy's volunteer management example, Claude delivers 12 ready-to-use email and message templates. They cover welcome sequences, training reminders, monthly newsletters, check-in requests, appreciation messages, event invitations and emergency communications. Each template comes with customization guidance and a suggested sending schedule, so it shows both what to adapt and when to send it. The assistant would list the message types she needs in her request to Claude, ask for a warm but professional tone as the example prompt does, and describe the museum's communication preferences and culture.